Governing Claude Code across a whole engineering organization was one of three different bets on Claude described for a Code with Claude London session about building AI-native at enterprise scale. In this case the scope is an entire healthcare engineering org. The session's description attributes the approach to Doctolib, setting it beside Delivery Hero's autonomous agent and monday.com's use of Claude inside its product.